**`end_turn` covers both finished and interrupted turns**

`end_turn` is a value of `stop_reason.type` on the `session.status_idle` event in Claude Managed Agents (beta). It appears when the agent completes a turn on its own, and it also appears when a `user.interrupt` event ended the turn. Because the two cases share one value, `stop_reason.type` alone doesn't show whether the agent finished its work. In either case, send a `user.message` when you have more for the agent to do.